**Showing a lawyer which classification factors are problems**

An attorney deciding whether a proposed worker can be a contractor needs to know which factors support the arrangement and which undercut it, and a summary would hide that. For this reason Step 3 of the worker-classification skill in Anthropic's claude-for-legal repository has Claude score each factor or prong of each researched test against the intake facts, one at a time. Those factors come from research on the applicable test, never from the skill's own file. The skill ships in the employment-legal plugin, where the command is `/employment-legal:worker-classification`.